Lumonic's plugin for Claude contains two table-view tools and two Excel tools:

```
views_table_query_guide
views_render_table
excel_functions_list
excel_formulas_validate
```

The first two carry the `views_` prefix and the last two carry the `excel_` prefix. In its Claude marketplace listing, Lumonic says the plugin can be used to build portfolio tables and to generate refreshable Excel formulas from its portfolio monitoring and reporting data.